`cocounsel-legal:deep-research` is a skill included in CoCounsel Legal, a legal research plugin listed in the Claude marketplace on claude.com. A description attached to the skill tells Claude when to use it. The stated conditions include a user specifically requesting legal research, a user specifically requesting Westlaw Deep Research (the kind of report that the plugin's listing says it delivers), and a user asking for CoCounsel Legal support.